A study profile has to exist before it can be adjusted, so Anthropic's law-student plugin checks for one first. Two conditions signal that setup was never completed: a missing config at `~/.claude/plugins/config/claude-for-legal/law-student/CLAUDE.md`, or a config that still contains `[PLACEHOLDER]` values. In either case Claude is told to send the student to `/law-student:cold-start-interview`, the plugin's setup interview. Reading that file is the opening step of the `/law-student:customize` skill in the claude-for-legal repository.